Claude Managed Agents is offered in beta on three platforms: the Claude API, Claude Platform on AWS, and Claude Models on Google Cloud (Anthropic managed). Its beta header is `managed-agents-2026-04-01`. The feature is not eligible for zero data retention (ZDR), with self-hosted Managed Agents under Legacy ZDR as the exception. Sessions are stateful resources, and their transcripts persist until the developer deletes them.